# Code review: a Claude API tool handler that stops too early

This Python sketch handles client-executed tools, the kind that the application runs itself. The helpers are the application's own and are not SDK functions: `send_request` calls the Claude API, `run_tools` executes `tool_use` blocks and returns a user message of `tool_result` blocks, and `as_assistant_message` turns a response into a conversation entry.

```python
response = send_request(tools, messages)
if response.stop_reason == "tool_use":
    results = run_tools(response)
    response = send_request(tools, [results])
show_answer(response)
```

**Comment 1: `if` should be `while`.** The model can't execute application code, so every call to a user-defined or Anthropic-schema tool is a round trip. After receiving results, Claude may ask for more tools. The handler must keep going while `stop_reason == "tool_use"`.

**Comment 2: the history is dropped.** The follow-up request needs three parts: the original messages, the assistant's response, and a user message with the `tool_result` blocks. This code sends only the third.

**Comment 3: cover every call.** A response can hold more than one `tool_use` block, so confirm that `run_tools` runs each of them.

**Comment 4: not every exit is an answer.** The loop ends on any stop reason other than `"tool_use"`, including `"end_turn"`, `"max_tokens"`, `"stop_sequence"` and `"refusal"`. Claude may have finished, or it may have stopped for a reason that the application should deal with.

Suggested revision, where `handle_exit` is application code that inspects the stop reason:

```python
response = send_request(tools, messages)
while response.stop_reason == "tool_use":
    results = run_tools(response)
    messages.append(as_assistant_message(response))
    messages.append(results)
    response = send_request(tools, messages)
handle_exit(response.stop_reason, response)
```